**Tines 3B: An Enterprise AI Platform Powered by Claude**

Tines 3B is an enterprise AI platform that appears on the Claude Marketplace on claude.com, marked as powered by Claude. Its stated purpose is to let an organization build, deploy and operationalize AI software securely, with visibility and control that extend across the whole enterprise.

The marketplace listing calls Tines 3B "the complete environment for enterprise AI." It supports that phrase with two claims. First, teams throughout an organization get a secure way to build software, deploy it and operationalize it. Second, those teams can put AI to work across three things that a company already has: its business systems, its data and its organizational knowledge.

*Division of labor.* Claude and Tines each supply a different part of the product. Claude powers what teams create, which the listing groups into intelligent applications, agents and workflows. Tines supplies the infrastructure and the controls that IT and Security teams need in order to support those applications, agents and workflows at scale.

*What this means for builders.* According to the listing, a team with an idea can turn it into a useful application, agent or workflow with Claude, and it does not need to assemble the underlying infrastructure or manage it. This fits the division of labor described above, in which infrastructure is the part that Tines provides.